**Q: If I move `build.md` into a `ci` subfolder of `.claude/commands/`, the folder becomes part of the command's name, so `/build` stops being what I type. Correct?**

It doesn't work that way. In the namespaced layout described by the command-development skill of Anthropic's plugin-dev plugin, a Claude Code command keeps its name, and the subdirectory appears as a namespace in `/help`. Two paths from the skill's example layout show the mapping:

```
.claude/commands/ci/build.md      # /build (project:ci)
.claude/commands/git/commit.md    # /commit (project:git)
```

So you still type `/build`. What the folders give you, per the skill, is logical grouping by category and an easier time finding related commands.